Open incidents that sit without an update for more than 72h, a templated value in the instructions, are put in front of the incoming on-call with the framing "close it or update it". Claude never closes them itself, per rule 2 of the kit's standing rules; its job is to attach the three-leg staleness evidence described in the lifecycle section of `ONCALL.md`. In Anthropic's On-Call Kit, the `handoff` skill includes this in its weekly Drift check under the name zombie list.